A home-inspection app lets inspectors send full-resolution phone photos to Claude Sonnet 5.5 while walking through a house. Long visits pile up dozens of pictures, and the developer is about to write code that drops the oldest ones from the conversation.

Sonnet 5.5 has preserved thinking, meaning each `thinking` block is checked against the messages sent before it. Removing a photo already sent through the Claude API is an edit that costs the reasoning after it. The most preferred approach is to downscale each image at ingestion, before the first request that carries it, so that keeping every image in the history is affordable.

This ranks first because it is the only option that loses nothing: all photos remain in the conversation and no thinking is invalidated. The app should store each downscaled photo as it was first sent and replay it untouched on every later request.